A librarian at a community college wants students to search a mixed collection by meaning: nutrition handouts, biology notes, history essays and literature summaries. No single subject dominates, so a specialist model seems a poor fit.

The Claude Cookbooks embeddings guide points to `voyage-2` from Voyage AI for general use. An embedding model converts text into a vector of numbers so that related passages land close together. The guide describes `voyage-2` as Voyage's latest base, or generalist, embedding model with the best retrieval quality, and says it achieves state-of-the-art performance across domains while retaining high efficiency. It has a context length of 4000 and a dimension of 1024, and it is the default model. She would embed her collection like this:

```python
import voyageai

vo = voyageai.Client()
texts = ["Sample text 1", "Sample text 2"]
result = vo.embed(texts, model="voyage-2", input_type="document")
```